# Troubleshooting: The Region Setting Does Not Control Where Data Goes

In Claude Desktop on third-party (3P), which sends inference to a provider that the organization configures, each provider determines residency differently. Find your provider below.

**Claude Platform on AWS: the workspace region was expected to fix the inference location.**
Cause: the workspace's AWS region sets the address that Claude Desktop calls, not where inference runs.
Fix: to keep inference in the United States on Claude 4.6 and later models, change the workspace's default inference geography to `us`, and allow only `us`.

**Claude Models on Google Cloud (Anthropic managed): the default inference geography shows `global` and can't be edited.**
Cause: this is expected. The value is `global` in every workspace, and the setting is read-only.
Fix: use Google Cloud's Agent Platform as the provider if you need to select a region.

**Microsoft Foundry: US Data Zone Standard isn't offered.**
Cause: the deployment is hosted on Anthropic, which offers Global Standard only.
Fix: deploy the model as Hosted on Azure. That option offers Global Standard, which may run inference in any available region, and US Data Zone Standard, which keeps inference within the United States. Conversation history still lives on the user's device, and on the remote host for SSH remote sessions.

**Google Cloud's Agent Platform or Amazon Bedrock: the region is correct, but conversations exist elsewhere.**
Cause: the inference region is one of three factors. Conversations are persisted wherever the user's device physically is. An SSH remote session host also sends that session's inference requests and stores its conversation at its own location.
Fix: check device and host locations. On Amazon Bedrock, also check the prefix of the inference profile.